Voice commands such as "dim the kitchen lights" reach a smart-home hub, which passes them to Claude Haiku 4.5 with a set of device-control functions. The team is considering Claude Haiku 5.5 and wants to know how the built-in overhead on each command would change.

When a request provides at least one tool, the Claude API automatically adds a tool use system prompt, and its tokens count toward the request's cost. On Claude Haiku 4.5 it is 496 tokens when `tool_choice` is `auto` or `none`, and 588 tokens when it is `any` or `tool`. On Claude Haiku 5.5 the matching figures are 286 and 406. The move would trim 210 tokens per request in the first case and 182 in the second. These counts exclude the tool definitions themselves and the `tool_use` and `tool_result` blocks.